Your preferred sandboxing platform may have no vendor-written guide for Claude Managed Agents. That absence does not rule it out for self-hosted sandboxes (beta), which move tool execution onto infrastructure you control. Anthropic's instructions for building an environment worker, the process that serves the session queue and executes tool calls locally, apply to every sandboxing platform, whether or not its provider has published an integration guide.